An `AbortController` backs each task in the Claude Managed Agents (beta) reference custom tool loop for TypeScript. One task starts per step and call, so calls are answered side by side. A task is aborted once its step is no longer needed, such as an approval prompt left open after another client allows the call, and all tasks are aborted when the loop ends. A failure in a task that wasn't aborted exits the process. Below, `steps` maps keys to the currently needed work.

```typescript
for (const [key, task] of tasks) {
  if (!steps.has(key)) task.abort();
}
for (const [key, start] of steps) {
  if (tasks.has(key)) continue;
  const task = new AbortController();
  tasks.set(key, task);
  start(task.signal).catch((error) => {
    if (task.signal.aborted) return;
    console.error(error);
    process.exit(1);
  });
}
```